**Q: App's done, built with Claude and the Bubble MCP. How do I ship it?**

You launch it from the Bubble editor, the visual builder where everything Claude made stays visible. Bubble's listing in the Claude marketplace says that when you're ready to launch, you deploy from the editor in one click. Publishing the mobile versions happens in the same place: you publish to the App Store and the Google Play Store from the Bubble editor too. The Bubble MCP (beta) is the connection Claude uses to build your screens and logic, and the listing describes deploying and publishing as steps that you take in the editor.